One shared function in an event-planning platform assembles every Claude request, and the team wants to measure the size of whatever it produces before sending. Most requests measure without trouble, while a handful come back as errors.

Claude's token counting endpoint (`messages/count_tokens`) suits this design because it accepts the same structured inputs used to create a message, including system prompts, tools, images and PDFs. Three kinds of input are valid on the Messages API yet return an `invalid_request_error` when counted:

- Server tools such as web search, web fetch, code execution and tool search, meaning every server tool except the advisor tool
- The MCP connector
- `image` or `document` blocks with a `url` or `file` source

Venue photos and floor-plan PDFs can be counted once they are sent as base64. For requests with server tools or MCP servers, the Messages API response reports the tokens used in its `usage` object.